A rule can only tell a model what to avoid, and it offers no guidance when something unforeseen comes up. Knowing the purpose of the work lets the model make the right call anyway. That reasoning is why Josefina Albert, of Anthropic's Education team, recommends giving Claude Fable 5 a colleague-style brief covering the audience, the deadline and what the result must accomplish. She still counts "keep it under two pages and use plain language" as a fine instruction. The advice appears in Anthropic's July 16, 2026 article "Working with Claude Fable 5 in Claude Cowork."